`object_key`, `item_id` and `user_profile_id` can appear in each entry of `transcripts` in a Safety Case file, Anthropic's investigation request in Enterprise Frontier Safeguards (beta). `object_key` locates the message's Transcript, a readable copy, in your Case bucket. It's `null` if Anthropic kept no copy, and the object can also be absent. Its folder is the workspace's UUID, not the `wrkspc_` ID, or `default` if the messages name no workspace. `item_id` is the `id` of the Messages API response. Anthropic can omit `user_profile_id` even if you sent a user profile.